**Comparing the Three Courtroom5 Tools**

The Courtroom5 plugin for Claude offers civil legal guidance through three tools. They share a scope: each is jurisdiction-aware, and the set covers serious civil matters across all 50 US states. They differ in the question that each one addresses for a self-represented litigant, a person in a civil case who has no attorney.

| Tool | What it is | What it provides |
|---|---|---|
| `case_intake_assessment` | A case intake assessment | Viable claims and first steps |
| `deadline_calculator` | A deadline calculator | Procedural deadlines and the consequences of missing them, by state and court level |
| `next_step_guidance` | Guidance for users mid-litigation | Next steps |

Two of the tools deal with steps, and the difference between them is timing. `case_intake_assessment` works at intake, where it identifies which claims are viable and what the first steps are. `next_step_guidance` is for users who are already in the middle of litigation and want to know what comes next.

The remaining tool, `deadline_calculator`, deals with dates. Courtroom5's Claude marketplace listing says that it returns precise procedural deadlines along with what it calls "miss-consequences," meaning what follows when a deadline is missed. Those results are given by state and by court level, so both the state and the level of court shape the answer.